The titling-compare subagent in Anthropic's Claude for Financial Advisors plugin returns three things to the estate-and-tax-brief skill: the comparison table, mismatches assigned to High, Medium or Low tiers, and the intended items that have no matching account at all. That last list is how an unfunded trust shows up. The subagent categorizes but does not order items within a tier; ranking by dollar size and consequence happens in Step 6 of the skill. It never states that a mismatch is legally deficient and never suggests a fix.